**GoodMem plugin: credential validation**

The GoodMem plugin, which provides memory infrastructure for AI agents through the Claude plugin marketplace, checks credentials ahead of time. Credentials for SaaS providers, meaning the hosted services that supply models, are validated before API calls are made. When a key is missing, the plugin gives an error message, which its listing describes as clear.